**Q: Any date check before Claude stages posts to HubSpot?**

There is one. The social-content-engine skill in Anthropic's small-business plugin tells Claude to compare each post's `scheduledAt` value against the current UTC time before calling HubSpot's `POST /social/posts`. The skill's reason is that HubSpot rejects posts scheduled in the past with a validation error. When a date has already passed, Claude is to tell the owner and ask whether to skip or reschedule the post. The skill's sample wording is: "The post scheduled for April 30th has already passed. Should I skip it, or reschedule it to next week?"